**Troubleshooting guidance for MCP tunnels on Claude Platform**

The Troubleshooting guide for MCP tunnels helps diagnose connectivity, TLS, and routing issues. An MCP tunnel, in research preview on Claude Platform, connects an upstream Model Context Protocol server to a Managed Agent or a Messages API request. For a deployment made with the Anthropic Helm chart, Anthropic recommends this guide when end-to-end verification fails, together with the pod logs:

```bash
kubectl -n mcp-tunnel logs deploy/mcp-tunnel -c mcp-proxy
kubectl -n mcp-tunnel logs deploy/mcp-tunnel -c cloudflared
```

The guide lives at `https://platform.claude.com/docs/en/agents-and-tools/mcp-tunnels/troubleshooting`.